A Connector Request in the beta Connectors API for Claude Enterprise records its history in RFC 3339 timestamps. The earliest ask among current requesters is `created_at`, the newest ask by a member is `latest_requested_at`, and the moment of the reported decision is `resolved_at`, which stays null while `pending`. Every requester answered by that decision shares one identifier starting with `rsln_`. It is null while `pending` or for decisions that predate such identifiers, and its field is `resolution_id`.